`inference_geo_required` is an HTTP 400 error code from the Claude API's Create a Message endpoint (`POST /v1/messages`). Two conditions together trigger it: the request sets no `inference_geo`, and the request's workspace has no default inference geo that the request can use. Either set `inference_geo` on the request or set the workspace's default to clear the error.